**Showing an agent's reply as it is written, in Python**

To display response text live in a Claude Managed Agents (beta) session, open the stream first and send the prompt second. Order matters because a connection opened after a model request has started gets no deltas (text fragments) for that in-flight event. The opt-in is the `event_deltas` argument of `client.beta.sessions.events.stream`, and the prompt goes through `client.beta.sessions.events.send` within the `with` block.

```python
with client.beta.sessions.events.stream(
    session.id, event_deltas=["agent.message"]
) as stream:
    client.beta.sessions.events.send(
        session.id,
        events=[{
            "type": "user.message",
            "content": [{"type": "text", "text": "List the top-level folders."}],
        }],
    )
    for event in stream:
        print(event.type)
```